`event_start` is emitted on a Claude Managed Agents stream with live previews enabled when a previewed event begins. It carries the `type` and `id` of the upcoming event. If that event is an `agent.message`, `event_delta` events follow, each holding a piece of incremental text.

```json
{"type": "event_start", "event": {"type": "agent.message", "id": "sevt_01abc..."}}
{"type": "event_delta", "event_id": "sevt_01abc...", "delta": {"type": "content_delta", "index": 0, "content": {"type": "text", "text": "Here is the summary"}}}
```